**Worked Example: Differentiating a Grade 4 Reading Lesson With `k12-lesson-differentiation`**

Suppose a teacher using Claude for Teachers shares a grade 4 reading lesson and mentions that several below-level students read the words correctly but haltingly. Here is how the English language arts (ELA) rules of Anthropic's `k12-lesson-differentiation` skill apply.

**Diagnosis.** Grade 4 falls within K–5, the only grades covered by rule R3.5, the foundational literacy prerequisite check. Claude is instructed to settle one question before choosing scaffolds: is the likely barrier decoding/fluency, or comprehension/vocabulary? The two call for different responses.

**Profile.** For grades 3–5 the skill assumes a fluency ceiling by default. Such a student decodes with adequate accuracy but has low automaticity, and this taxes working memory and degrades comprehension. The teacher's description fits, so read-aloud permission, partner reading and echo reading take priority, alongside comprehension scaffolds.

**The teacher plan.** Because fluency appears to be the primary barrier, Claude is told to put a foundational literacy flag under BELOW TIER. The flag would say, for example, that comprehension scaffolds will not close the gap if students cannot read the text aloud fluently, that the prerequisite need is decoding/fluency intervention delivered separately, and that read-aloud bridges access while that support is in place without substituting for it.

**The worksheet.** Permission for read-aloud or partner reading stays on the teacher's side and is not embedded in the student worksheet. The skill accepts it as an access bridge for students with decoding gaps who get phonics intervention separately, and never as a replacement for that intervention.